**`autoModeClassifierModel` in Code sessions**

`autoModeClassifierModel` is a Claude Desktop on 3P (third-party) configuration key that sets the model for Claude Code's built-in safety check in **Auto mode**, until that check ends. The app passes the key directly to the Claude Code process behind each Code session. Unlike most always-applied keys, it can be outranked: Claude Code managed settings that set `CLAUDE_CODE_AUTO_MODE_MODEL` can take priority over its value.